**Anthropic managed** is one of two cards on a workspace's Data retention page in the Claude Console that take the workspace off Enterprise Frontier Safeguards (EFS, in beta). The other is **Legacy ZDR** (Legacy Zero Data Retention), which you can choose if it is listed. Selecting **Anthropic managed** can also turn Anthropic Human Review back on. When the card can't be selected, change your organization's policy for new workspaces first, and then return to the workspace to select the card and save.